**Q: Where do I open Claude Cowork in the browser? And on my phone?**

In a browser, go to claude.ai and start a Cowork session from the home screen. On a phone, open the Claude app for iOS or Android and choose Cowork from the sidebar. Those are the entry points that Anthropic gave on July 7, 2026, when it announced Claude Cowork for mobile and web. Beta access was to roll out over several weeks from that date, with Max users first and more plans after them. For the full Cowork experience, Anthropic directs users to download the Claude desktop app.